The LogMeIn Resolve connector for Claude is described in its Claude marketplace listing as "most valuable where endpoint data meets everything around it". The listing offers two examples for IT teams and managed service providers: correlating an alert with the ticket it produced, and turning device and ticket history into a report that a client can read.